Tobias coordinates volunteers at an animal shelter and looks after its public accounts. He once saw an adoption day announced with the wrong date, and he is wary of any tool that might send something out before he has read it. His question is whether he keeps the final say.

According to its Claude marketplace listing, the Hermoso Social Scheduler plugin, which publishes and schedules posts to a user's own connected accounts, waits for that approval. The listing says: "Each post and change is shown as a preview and runs only after you approve it." The rule covers changes as well as new posts. If Tobias prepares an announcement, he sees a preview first, and a later correction to the date is also previewed and runs only once he approves it.